Running Claude Code with telemetry or feature flags turned off, through `DO_NOT_TRACK`, `DISABLE_TELEMETRY`, or `CLAUDE_CODE_DISABLE_FEATURE_FLAGS`, still allows a React design system to be published to claude.ai. It takes v2.1.334 or newer, with `ANTHROPIC_BASE_URL` either left unset or aimed at `api.anthropic.com`. Versions from v2.1.329 up to that point work only with feature-flag fetching on. These are the version requirements for publishing an artifact with `/design-sync`.